**Q: My rule flags a chat file as labeled whenever `purview_sensitivity_labels` from the Claude Compliance API has the type `found`. That covers it, doesn't it?**

Not quite. This metadata field reports the Microsoft Purview sensitivity labels that a file had at upload, but `found` alone does not mean that the file had a label. In fact, `found` with an empty `labels` is the only result meaning that the file had no label. A rule that looks for labeled files must therefore test the entries of `labels` and not only `type`. The rule also needs a path for unfamiliar values: if `type` is something it does not recognize, it should treat the answer as not known.